**How organization webhook deliveries work**

Organization webhooks, a beta feature of the Claude API, let Anthropic send events about your organization to a URL that you register, called an endpoint. One such event reports a customer-managed encryption key that has stopped working. Each attempt to send an event is a delivery, and deliveries conform to the Standard Webhooks specification.

Three headers accompany every delivery: `webhook-id`, `webhook-timestamp`, and `webhook-signature`. The receiver should treat an event as untrusted until it has verified the signature against the endpoint's signing secret, the `whsec_`-prefixed value created along with the endpoint. Any Standard Webhooks library can do this verification.

Anthropic judges an attempt by the response. A `2xx` status of any kind, returned within 5 seconds, is a success. Every other response is a failed attempt, and so is silence. A receiver therefore answers first and performs slow work afterward.

Failure leads to a few retries spread over the next few minutes. When all of them fail, the event is dropped. Because that window is small, a brief outage of your endpoint is enough to lose events.

An event can also arrive more than once. The copies share one event `id`, equal to the value of the `webhook-id` header, and that value is the key to deduplicate on.

Some conditions disable the endpoint altogether. Anthropic does this when the endpoint answers with a redirect (`3xx`), when its URL resolves to a non-public IP address, or when deliveries to it keep failing. Events that occur while an endpoint is disabled are skipped, and Anthropic does not send them at a later time.